**The assistant message in a Claude tool-use history**

`{"role": "assistant", "content": response.content}` is the entry that records Claude's reply in the message history of a Claude Messages API conversation. It carries the whole reply, including every `tool_use` block (Claude's requests to run tools). The client appends it first and then appends the user message with the tool results. In the Anthropic Python SDK, where `response` comes from `client.messages.create(...)` and `results` is a list of `tool_result` blocks:

```python
MESSAGES.append({"role": "assistant", "content": response.content})
MESSAGES.append({"role": "user", "content": results})
```